Brandon Fuller, CTO of the legal document delivery company ABC Legal, had his team define every agent as code from the moment the company first deployed Claude Managed Agents. He regards code as the natural form for an agent. In his words, "an agent is really just structured text, a prompt plus configuration, and anything that is text can live in a repository where the whole company can see it, review it, and improve it."